Clusters in a Field monitor brief (a Claude Managed Agents quickstart) are groups of findings that share a theme, not a source. The prompt has the agent name each cluster by its claim or shift, preferring "inference-time scaling beats more params for reasoning" over "5 papers about o-series models". Every cluster then gets three things: a one-paragraph synthesis, the 2-3 strongest sources, and a "so what" line saying whether the finding changes how a builder should work today or is lab-only.